**What arguments does the evaluation script in the mcp-builder skill take?**

The evaluation harness of the mcp-builder skill, in Anthropic's anthropics/skills GitHub repository, is `scripts/evaluation.py`. It tests an MCP server against a file of question-and-answer pairs. The script has one positional argument, `eval_file`, which is the path to the evaluation XML file. Everything else is an optional flag: `-h`, `-t`, `-m`, `-c`, `-a`, `-e`, `-u`, `-H` and `-o`. The usage line shows them all:

```
usage: evaluation.py [-h] [-t {stdio,sse,http}] [-m MODEL] [-c COMMAND]
                     [-a ARGS [ARGS ...]] [-e ENV [ENV ...]] [-u URL]
                     [-H HEADERS [HEADERS ...]] [-o OUTPUT]
                     eval_file
```

Case matters for one pair: lowercase `-h` shows the help message, while uppercase `-H` passes HTTP headers.